A data engineer at a county health department maintains the dashboards that leadership reads every Monday. He has been asked to add a panel on how much the department uses Claude and what it costs, and he would like the numbers to arrive in his own tooling instead of being copied over by hand.

For Claude for Government, the way to do that is the Analytics API, which Anthropic announced in beta on Dec 17, 2026. Its purpose is to bring usage and cost into an organization's own tools. Turning it on is an admin's job, so the engineer asks the department's admin to go to Settings > Config and enable the Analytics API there. Because the API is in beta, he notes that status in his project plan.